Why would the technology chief of a company serving lawyers and accountants call Claude Fable 5 a critical evolution in what AI can do for knowledge work? Thomson Reuters CTO Joel Hron holds that view, and his reasons were presented on July 8, 2026, in a piece tagged with three products: Claude Platform, Claude Enterprise and Claude Code. Anthropic titled it "Working at the frontier: How Thomson Reuters builds AI for high-stakes professional work."